**Q: I'm a grad student and I get the feeling my advisor and I judge my project by totally different yardsticks. How would the bio-research plugin have me bring that up?**

The Optimization Function Selection skill in Anthropic's bio-research plugin recommends an alignment conversation with your PI or committee, and it scripts four lines:

1. "I want to make sure we're aligned on how this should be evaluated"
2. "I see this as [framework], scoring [X] on [axis 1] and [Y] on [axis 2]"
3. "Do you agree, or do you see it differently?"
4. "This matters because...", followed by an explanation of the downstream implications

The framework is the project's evaluation category, such as basic science or technology, and the axes are the two metrics it is scored on.